The head of litigation at a shipping firm decides to log an urgent dispute without a conflicts check, and asks what trace that decision will leave.

Path 3 of the conflicts gate in `/matter-intake`, a skill in the litigation-legal plugin of Anthropic's claude-for-legal repository, permits the bypass only if the user explicitly acknowledges it. The status stays `not-run`, and an override is recorded:

```yaml
conflicts:
  status: not-run               # preserved as-is
  override:
    by: [user name]
    date: [YYYY-MM-DD]
    rationale: [why conflicts were bypassed — permanent record; does not auto-expire]
```

The `conflicts.override` field is visible in every `/portfolio-status`, every `/matter` briefing and every `/matter-update` until it is removed. The skill never removes it. Only an explicit user edit to `_log.yaml`, the matter log, takes it out, after conflicts are actually cleared.